**Interrupting, stopping and confirming: a comparison for Claude Code 2.1.281**

Several controls in Claude Code interrupt work or ask for a decision, and version 2.1.281 changed how five of them behave.

| Control | Where | Behavior as of 2.1.281 |
|---|---|---|
| Send now (ctrl+enter or ctrl+x ctrl+s) | During a turn | It moves running tools to the background instead of cancelling the turn. |
| `x` | `/workflows` list | It stops the run the pointer is on. |
| `x` on a running `/ultrareview` | `/tasks`, the background tasks list | It asks for confirmation before stopping the review. |
| Stop | Claude Tag in Slack | A short line appears in the thread, naming who stopped Claude's response and saying to mention @Claude to continue. |
| Confirmation options | Remote Control confirmation | They are briefly inactive again after the terminal window regains focus. |

The position of the pointer decides which workflow run `x` stops, and the same release added ways to move it. The `/workflows` and `/mcp` lists page with PgUp/PgDn and Home/End, take j/k and the mouse like other lists, and have arrows that follow `select:previous` and `select:next` rebinds.

Remote Control's short inactive period has a stated purpose: a key pressed while switching back to the terminal cannot answer the confirmation. Its attachment downloads also changed, reusing connections and skipping files already downloaded in the session.

Claude Tag received a second change besides the Stop line. Asked for its routine list in a Slack thread, Claude shows that thread's own scheduled tasks by default instead of every routine in the channel.